The database administrator who looks after a company's general ledger (GL) gets a request to let a new month-end automation connect to it. Her questions are practical: which component will hold the connection, can it change anything, and does it also open files sent in by suppliers?

For the Month-End Closer managed-agent template in anthropics/financial-services, a single tier holds the connection. The `rollforward` / Orchestrator tier has the internal-gl connector, and that connector is read-only. The other two tiers, `ledger-reader` and `poster`, have no connectors at all.

This tier does not touch untrusted documents, which in this template means supporting invoices and vendor statements; those are handled by `ledger-reader`. Its tools are `Read`, `Grep`, `Glob` and `Agent`, a list that includes neither `Write` nor `Edit`. She can approve knowing that the tier with ledger access only reads from it.